**Why an empty History doesn't explain a missed pull request**

An absent row in **History** can't tell you why a pull request went unhandled, because events skipped for being from a fork, for being a draft, or for lacking write access are never listed there. Look at the PR itself: its origin, its draft state, and, when the repository is public, the write access of both its author and whoever triggered the event. These are the troubleshooting points for pull request events on the GitHub trigger of a Claude Code cloud scheduled task, a feature in research preview that was once called a routine.